**Several examples for a tricky task**

Suppose you want Claude to sort tweets by sentiment, and some of the tweets are sarcastic, sounding positive while meaning the opposite. For difficult scenarios of this kind, you can place more than one sample input/output pair in the prompt. Supplying multiple examples this way is called multi-shot prompting.